**A budget workbook that always opens with the side pane**

A finance analyst finds that the Claude task pane appears every time she opens the quarterly budget in Excel, and she closes it by hand each morning. Claude for M365 has a per-file control for this: the **In this file** switch, found under **Auto-open Claude** in the add-in's settings. It becomes available after she has signed in or connected and the chat has opened, and it shows the current value of `Office.AutoShowTaskpaneWithDocument`, the document setting that asks Office to open the pane with the file.

Switching it off writes `false` into the workbook, which is the method Microsoft documents for disabling automatic opening. The value remains off until someone switches it back on, which writes `true`. She must save the workbook afterwards, because a change in either direction only takes effect once the file is saved.